The two-person team behind a discharge-instructions rewriter for a community hospital has working code and only synthetic test data. Real patient records come next, and the developer is drafting an email to find out who at Anthropic handles the health-data paperwork.

For eligible organizations, the process is available in the Claude Console. There they can review and execute the Business Associate Agreement (BAA) and enable HIPAA readiness for the Claude API directly. HIPAA readiness is Anthropic's arrangement for organizations that handle protected health information (PHI), and it takes both the signed BAA and a HIPAA-enabled organization. One boundary matters here: enabling HIPAA readiness from Console settings is supported, but processing PHI through the Console interface is not covered. Once setup is complete, the rewriter should send records to `api.anthropic.com` using features that the feature eligibility table lists as eligible.